Claude Sonnet 3.7 was the newest Claude release when Genspark CTO Kay Zhu tried an agent loop with it at home in early 2025. An agent loop lets the model decide each next step. "It knew when to stop and knew which tools to call," Zhu said in Anthropic's Genspark customer story. "When some tool returned an error message, it would know what alternative way to try." That recovery behavior was the missing piece, and Genspark rewrote its product around it.